**`Auto mode couldn't check this action`**

When Claude Code developers behind an LLM gateway see this message, the first thing for the operator to examine is the `tool_use` IDs in the response. Take a logged auto mode request from the tested session, the first one with a `safeguards` field, and compare its response on both sides of the gateway. If the IDs are missing or have different values, configure the gateway to pass them through unchanged, as auto mode's server-side checks require.